A point-of-sale vendor confines each bakery client's role to one workspace by allowing `aws-external-anthropic:*` on that workspace's ARN. An onboarding step running under the role tries to register an encryption key and is refused, and the developer asks what the role can still do.

On Claude Platform on AWS, the workspace ARN constraint silently filters account-scoped IAM actions out of the wildcard. The encryption key actions and the account-scoped telemetry destination actions are among them, so key registration has to happen elsewhere; keys can also be registered in the Claude Console.

Two related operations remain. Through `UpdateWorkspace`, the role can attach an encryption key that is already registered to its own workspace. And given a telemetry destination's ID, it can add its own workspace to that destination or remove the workspace from it. The onboarding step can therefore work with a key and a destination set up beforehand.